Kwame, a project coordinator, has Claude open in both Excel and Word. He logs out in Excel to enter a new gateway token, then finds that the Word pane wants him to sign in and his connectors are no longer signed in.

This is how logout works in the Claude Office add-in. Selecting More options, then Logout, removes the stored token or key and also removes connector sign-ins. It can sign out other Claude panes on the same device as well.

To recover, he enters his credentials in any pane that was signed out and signs in to his connectors again. Because the stored token or key is removed, he should have the current one from IT ready before logging out. The same action deletes saved Claude for Outlook conversations and writing style, after a confirmation prompt.